**Q: Is there a print or verbose option on the `Anthropic` client for dumping its trace spans while I work in a Python script?**

Printing spans is configured on the OpenTelemetry side, on the tracer provider. Wrap a `ConsoleSpanExporter()` in a `SimpleSpanProcessor`, add it with `provider.add_span_processor(...)`, and each span from the Anthropic Python SDK is printed to the console.

```python
from anthropic import Anthropic
from opentelemetry import trace
from opentelemetry.sdk.trace import TracerProvider
from opentelemetry.sdk.trace.export import ConsoleSpanExporter, SimpleSpanProcessor

provider = TracerProvider()
provider.add_span_processor(SimpleSpanProcessor(ConsoleSpanExporter()))
trace.set_tracer_provider(provider)

client = Anthropic()
```

The client itself needs no arguments in this setup. Make sure `trace.set_tracer_provider(provider)` runs before the first Claude API call you want to see, such as a `client.messages.create(...)` request.